**Q: My function has finished and I'm holding its output. What should the follow-up request to Claude look like?**

Extend the conversation by two messages: Claude's reply as the assistant turn, then a user turn containing a `tool_result` block. Its `tool_use_id` matches the `id` of the `tool_use` block in which Claude requested the call. In the Anthropic Python SDK, with `response`, `tool_use`, `tools` and `messages` left from the first request and `result` holding your output:

```python
messages += [
    {"role": "assistant", "content": response.content},
    {
        "role": "user",
        "content": [
            {"type": "tool_result", "tool_use_id": tool_use.id, "content": result}
        ],
    },
]
followup = client.messages.create(
    model="claude-opus-5-6",
    max_tokens=1024,
    tools=tools,
    messages=messages,
)
final_text = next(block for block in followup.content if block.type == "text")
```

The second Messages API request includes the same `tools`. Claude then answers the original question in a `text` block.